Fast mode, requested on the Claude API with `speed: "fast"`, was removed for Claude Opus 4.6 on June 29, 2026. Requests to `claude-opus-4-6` that still carry the setting do not return an error. They run at standard speed and are billed at standard rates instead of premium pricing. The `usage.speed` field in the response reports which speed was used. Developers who want to continue with fast mode migrate to Claude Opus 4.8.